Priya drafts her novel in Claude, with chapters stored in a project. A writing-tracker app offers a button to sign in with her Claude account, and she hesitates: would the tracker get to read her manuscript?

Approving a sign-in through Sign in with Claude, which is in beta, doesn't share her chats, projects, files, or memory. The app also never sees the credentials she uses to log in to Claude, whether that is her Google password or a login link. The approval page lists what the app is asking for, such as her name or email address, before anything is shared.

One exception matters. Connecting an app to Claude is a separate step from signing in to it. If Priya also connects the tracker to Claude, Claude can send it information from her chats.